**Recipe: finding a small toolbar icon with a crop (Claude API, Python)**

Tiny targets suffer when Claude downscales a large image to fit the model's native resolution, because small elements lose precision. One remedy is a model on the high-resolution tier. The other, used here, is to send only the region of interest.

1. Cut out the area around the toolbar and record the crop origin, meaning where the crop's top-left corner sits in the full image. Suppose it is `(1200, 640)` and the crop measures 400×300.
2. Ask for absolute pixels and name the format: *"Return the bounding box of the settings icon as `[x1, y1, x2, y2]` (top-left and bottom-right corners) in pixel coordinates."* Avoid requesting a normalized range such as `0` to `1000`, which Claude handles poorly. Your code can normalize afterward.
3. If a program consumes the answer, define a schema with structured outputs, for instance an object with one four-number array for each detected element, so the reply is JSON and not prose.
4. Add the crop origin to both corners.

```python
def to_full_image(box, origin):
    x1, y1, x2, y2 = box
    ox, oy = origin
    return [x1 + ox, y1 + oy, x2 + ox, y2 + oy]

to_full_image([35, 48, 71, 80], (1200, 640))  # [1235, 688, 1271, 720]
```

Addition is correct on both axes because `(0, 0)` is the top-left corner of whatever image Claude receives, x grows rightward and y grows downward.

One caution applies to large crops. Claude reports positions in the image it processes, after any resizing. The 400×300 crop fits both tiers' limits, so its values need only the offset. A crop that Claude would shrink must be pre-resized to the size Claude will use, or left for Claude to resize; either way, scale the coordinates back to the crop's dimensions before adding the origin.